The count N in `replayed thinking blocks in the later request: N` deserves as much attention as the verdict beside it in `prefix_diff.py` output. This Python script diffs consecutive captured Claude API requests to find edits that break preserved thinking, the check applied to replayed `thinking` blocks on models such as Claude Fable 5.1. With N at 0, no block was there to be checked, and the pair proves nothing about preserved thinking. Expect zero often on a conversation's first pair and from harnesses that strip thinking.